**Which headers a request to create a dream needs**

Creating a dream, the Claude API job that reads past sessions and produces a reorganized memory store, is a beta feature, and every create request has to name the beta. You can leave out `anthropic-version` and `anthropic-workspace-id`, since `POST /v1/dreams` treats both as optional. The piece you cannot skip is the `anthropic-beta` header containing `dreaming-2026-04-21`. These curl flags send the optional version header alongside the required beta value:

```bash
-H 'anthropic-version: 2026-10-21' \
-H 'anthropic-beta: dreaming-2026-04-21'
```